`banner` is a Claude Desktop managed configuration key of type `object` that sets the organization banner. It first shipped in Claude Desktop v1.7196.0, released on 2026-05-12, and was the only configuration key added in that release. The name `banner` is the MDM (mobile device management) key name, the form an administrator uses when deploying Claude Desktop settings through a plist or the registry.